Students who finish early in a differentiated math lesson need a task that is aligned to the standard and is not busywork, and they need it on their own page. Describing such a task in the teacher plan alone is treated as a failure, so the wording is addressed to students and printed on every one of the three tiered worksheets. Its text is stored in `shared.anchor_activity`. Rule R5 in the math reference of Anthropic's `k12-lesson-differentiation` skill names this task the anchor activity.